**Briefing: Anthropic and Lovable's webinar on running Claude in production**

"Building for production ready use-cases: How Lovable scales with Claude" is a webinar presented jointly by Anthropic and Lovable and offered on demand. Anthropic's webinar page bills it as a technical deep dive showing why leading engineering teams are choosing Claude for production environments, meaning systems that serve real users.

**Who presents.** Three speakers are featured. Anisha Bhalla (GTM) and Prithvi Rajasekaran (Applied AI) represent Anthropic. Alexandre Pesant, Lovable's AI Lead, represents the customer side.

**What Lovable contributes.** Anthropic's page calls Lovable "a leading app development platform." In the session, the company recounts its real-world experience of putting Claude into production for its own users. According to the page, that account includes "measurable improvements in development velocity and code quality." This wording is the page's description of Lovable's results, and the listing itself attaches no figures to it.

**How the material is delivered.** The webinar relies on two kinds of content. One is live coding demonstrations. The other is detailed insight into customer usage and adoption. Through these, the page says, viewers see concrete performance benchmarks and learn strategies for implementing Claude in their own development workflows.

The session therefore pairs one company's account of a production deployment with demonstrations and guidance meant for other teams to apply.